A silent pass damages an eval's headline number just as a silent 0 does. Either can slip into an eval of a Claude application when something other than the model goes wrong: the grader fails, a tool throws, output cannot be parsed, `max_tokens` clips the response, the call times out, or an API or rate-limit error outlasts the retries. Deciding how each of those six events is treated, separately from real answers, is the job of the eval runner.